**Starting simple when developing a Claude prompt for evaluation**

Keeping prompt development manageable is easier when the first draft is short. A single sentence that asks Claude to solve a task, with the task text inserted at the end, serves as a starting point for evaluation. Claude Academy's "Claude with Amazon Bedrock" course does this with the wording "Please provide a solution to the following task: {task}", written as an f-string in Python so that `{task}` is replaced by a task description. The course labels this initial template "Prompt v1".